**Q: When Claude asks me several multiple-choice questions in a Code session in Claude Desktop, do I have to type out each answer? Also, can I get rid of old Cowork sessions?**

Claude Desktop v1.15200.0 (2026-06-23) addressed both. In Code, it added an inline card for multiple-choice questions from Claude. You pick an option on the card and step through the questions one by one. Your choices are not sent as you click: they go to Claude together as a single reply after you have stepped through the questions.

For Cowork, the same release added the ability to delete sessions, and it offered that action in three places: the sidebar, the recents view, and the Spaces view.